An infrastructure consultant is scripting a client's first export of Claude API tracing data. The script has to say, at setup time and in later changes, which of the client's workspaces the export applies to, and he is looking for the request type that expresses this.

In the Claude API's beta Telemetry Destinations endpoints, the export target is a telemetry destination, an OpenTelemetry destination registered for the organization. A create or update request sets the workspaces it covers with `BetaTelemetryDestinationWorkspacesParams`, which takes one of three forms:

- `BetaTelemetryDestinationWorkspacesAllParams`
- `BetaTelemetryDestinationWorkspacesIncludeParams`
- `BetaTelemetryDestinationWorkspacesExcludeParams`

The same type serves both requests, so his script can share that code between them:

```
POST /v1/organizations/telemetry_destinations
POST /v1/organizations/telemetry_destinations/{destination_id}
```

The first line registers a destination. The second changes an existing destination's settings, its state, or which workspaces it covers.